**`time_bucket_width` and dimensions under a parent organization's key**

`time_bucket_width` must be `1d` or not set when a parent organization's key, which reports across child organizations, groups by `claude_project_id` in Claude Platform's Usage and Cost Analytics API (beta header `analytics-usage-cost-2026-08-24`). The values `1h` and `1m` aren't available, the range can be up to 31 days, and no other dimension such as `model` can be added. Breaking a limit returns a `400` error. The same key can't call Get Chat Project Usage or Get Project Usage, so project names come from each child organization's Analytics API key.